A 400 error on Amazon Bedrock requests that don't name a linked project (a Bedrock project tied to an end customer's user profile) can result from a platform enabling a program too broadly. That program is Enterprise Frontier Safeguards (EFS). Switching it on for an entire AWS account or AWS Organization also breaks the separation between end customers. The correct scope is per project, for eligible end customers only, with a separate eligibility attestation from the platform for each.